# Troubleshooting: a Claude API memory comes back with `content` set to `null`

**Applies to:** the beta memory store endpoints of the Claude API, where each memory is a text document at a path inside a memory store.

**Symptom.** A response includes a memory whose `content` is `null`, although `content_size_bytes` and `content_sha256` both have values.

**Likely cause.** The response used the `basic` view. Under `view=basic`, the API sets `content` to `null`, while the size and the SHA-256 hash are filled in regardless of view. A `null` here says only that the text was not included.

**Check which operation produced the response.** List, create, and update calls use `basic` unless told otherwise, so `null` is their normal result. Retrieve calls default to `full`. If a retrieve call returned `null`, look for `view=basic` in its query string and remove it.

**Fix.** Fetch the memory with Retrieve a Memory and no `view` parameter:

```
GET /v1/memory_stores/{memory_store_id}/memories/{memory_id}
```

**Related question: the memory's path changed, so how do I reach it?** Use the ID you already have. Retrieval, updates, and deletion all identify a memory by ID, and a new path does not produce a new ID. The retrieved object includes a `path` field that shows where the document sits.

**When no fix is needed.** If your code only watches for edits, the `null` can stay. Store `content_sha256` and `content_size_bytes` from each response and compare them on the next one; they exist so that changes can be detected without downloading the text.